The `anthropics/anthropic` Terraform provider is Anthropic's official tool for managing Claude Platform resources as code. Its approach is declarative, and workspaces and agents are examples of the resources it manages. The provider is one of four kinds of official tooling for the Claude API, next to the `ant` CLI, the client SDKs, and the libraries and integrations.